**Q: Hackathon tonight, short on time. Can I plug a remote MCP server into Claude now and read its terms later?**

Do the review first. Before you connect Claude to any remote MCP server through the Anthropic MCP connector API, look at two things: the server's security practices and its terms. Then connect only if it is a server you trust.

Remote MCP servers give Claude remote access to services and tools over the MCP protocol, and the check applies to each one individually. It also covers the example servers in the Claude Platform documentation, because those are third-party services that Anthropic does not own, operate, or endorse. If you plan to use three servers tonight, that means three reviews.